The client-intake skill in Anthropic's claude-for-legal legal-clinic plugin tells Claude to end its output with a next-steps decision tree, a set of options for what to do next. The tree follows the definition under the `## Outputs` heading of the plugin's CLAUDE.md file. Claude presents the options and leaves the choice among them to the lawyer; in the skill's words, "The tree is the output; the lawyer picks."